**Two kinds of "Text from file" header in my remote transcripts: one with a hash, one with only a path. What's the path-only one?**

It marks a connector result that was saved to a file, something that happens in some Claude Enterprise organizations. In the Compliance API remote session transcript, the `tool_result` holds the file's path and a short preview, then ends with one or more entries. Each opens with the line `[Text from file <path>]`, followed by saved text.

Allow for several entries, and also for none: they can be missing, for example when the result was too long to show in the conversation.

The header with a hash is for text sent to a connector, and that text can be verified. Saved text has no hash to check against.